Priya leads a customer support team and has a calendar reminder every Monday that says "ask Claude for the weekly roundup." When she is in meetings or simply forgets, the roundup does not get made, and the team starts the week without it.

Claude Cowork solves this with scheduled tasks. A Cowork task can run on a schedule that she sets, so recurring work happens without her starting it. Running on a schedule is something only Cowork does. Claude Chat is a conversation that she has to be present for at every turn. Priya describes the roundup as a Cowork task, sets it to run each Monday, and deletes the reminder. Her remaining part is to review the result and to approve anything consequential, such as posting a message to the team.